# Timeline: the life of a managed computer under Claude Code's HIPAA example settings

The HIPAA settings example in the anthropics/claude-code repository supplies `settings-hipaa.json`, deployed as `managed-settings.json`. Its README's instructions and warnings apply at different points in time.

**Before deployment.** Note which sessions the file will never govern. The Claude Code GitHub Action, personal accounts on unmanaged computers, and browsers or other apps don't read the computer's settings, and the README leaves them to your identity provider and network controls.

**Right after deployment.** On one managed computer, confirm the settings loaded. Then have Claude run two commands, putting your Git host in the second:

```
curl https://example.com
curl -I https://github.example.com
```

The first should fail. The second should get an HTTP response, since that host appears in `sandbox.network.allowedDomains`. Finally, verify that your collector receives Claude Code events and that `user_prompt` events show `<REDACTED>` in the `prompt` attribute.

**During daily work.** Claude Code (local mode) reads repositories, issues, and CI output. The README warns that instructions injected into that content can direct Claude to move content through the developer's own shell and Git, with the sandbox network allowlist as the only limit on the destination.

**After every edit.** Repeat the same checks on one managed computer.

**When the retention period ends.** The sample's period for local session data is 30 days, but data can last longer. Cleanup runs only when Claude Code runs, and auto memory is never deleted by it.

**When a developer leaves.** The documentation page "Manage local session data" covers what to delete.